**Why Claude's memory returns after an owner switches it back on**

An owner who re-enables memory for a Team or Enterprise organization will find that Claude can draw on what it had summarized before, and exports taken during the off period still contain memory. This happens because switching the feature off across the organization deletes none of the memory synthesis data, the summaries of insights built from chats. The behavior belongs to the organization-level memory control in Claude's legacy memory, which a few organizations still use.